An agent that drives a desktop or a web page sends Claude captures of what is on screen, and a capture from a large monitor may exceed what the model accepts. The Claude API will not scale that capture down, even though it normally does so for images in a message; it answers with a validation error. The exception to automatic resizing applies to screenshots and zoom images placed in a `tool_result` for the computer use and browser use toolsets.